A platform engineer has two scripts that run before each of Claude Code's tool calls, and one of them rewrites the tool's input. He wants the rewrite to survive when both scripts respond, and he wants failures to be easy to spot when he scrolls back.

These scripts are PreToolUse hooks, and Claude Code 2.1.326 improved them in three ways. A hook's `updatedInput` is kept better when more than one hook answers a tool call, so the rewrite now runs in more cases. When a PreToolUse hook exits 127, the error says its check may not have run.

The transcript also shows hook failures, blocks and timeouts more clearly. Failures are red instead of grey, a hook that stops Claude is yellow, and the reason is shown under them.